**So the canvas-design skill is trying to avoid that AI-generated look, correct?**

Correct. In an instruction marked critical, Anthropic's canvas-design skill sets the goal as "human-crafted quality (not AI-generated)". Claude is told to create work that looks as though it took countless hours and as though someone at the absolute top of their field labored over every detail. Composition, spacing, color choices and typography are all supposed to show expert-level craftsmanship. The skill also has Claude double-check that nothing overlaps, that the formatting is flawless and that every detail is perfect.